**The Artifact tool and symbolic links**

The Artifact tool in Claude Code was changed in version 2.1.361, released January 6, 2027, to refuse a publish that goes through a symbolic link. Along with the refusal, it tells Claude to retry from the real path. Previously the tool asked on a card, which remote sessions can't always approve.